A developer who wants an agent to reach Slack, GitHub, Google Drive or Asana might expect to write integration code for each service and manage its OAuth flows. Anthropic, writing about the Claude Agent SDK on September 29, 2025, says that work can be skipped by using standardized integrations that take care of authentication and API calls on their own. Those integrations come from MCP, the Model Context Protocol.